For employment, consulting, statement-of-work (SOW), and work-for-hire agreements, the check for a gap in the IP assignment has to come ahead of the other review steps. Separately, the jurisdiction note in the review memo has to match the user's practice profile, which must actually have been loaded from CLAUDE.md. Both conditions are verified before delivery, as items on the quality checklist of ip-clause-review, a skill in the ip-legal plugin of Anthropic's claude-for-legal repository.